**Cloud Audit Logs for Claude Tag's Google Cloud exchange**

Cloud Audit Logs can record why Google Cloud refused an exchange from Claude Tag's federated agent access. Two entries matter. The Security Token Service API entry covers the token exchange, and the IAM Service Account Credentials API entry covers impersonation, which applies when the connection names a service account. Both belong to the Data Access audit logs, a category Google keeps off by default. Google also doesn't log every refused exchange, so an absent entry is no proof that the token wasn't issued.